An online store's support bot has a simple loop: find each tool call without an answer in the latest reply and execute it. During one chat, the first model requests a refund tool, then refuses, and another model takes over. The loop would still issue that refund.

With Resumable Messages, a Claude API beta using the header `resumption-2026-10-08`, the application should not run that call. It is a skipped call: it has no result, and it sits before a `fallback` block, the marker of the model change, in the same `assistant` message. The API skips such calls.

The bot's loop needs a position check. When an `assistant` message contains a `fallback` block, unanswered calls ahead of that block are left unexecuted. The complete refund call still goes back in `messages` unchanged on later requests.